# Design note: which component holds which secret

A Claude Code deployment with the self-hosted Agent Proxy spreads its secrets across several parts. This note records what the orchestrator, the runner, and the proxy each hold.

## Orchestrator

The orchestrator is optional, and using one is recommended. It keeps the environment secret, the credential that registers runners. Whenever a session is queued and no runner is available, the orchestrator starts a runner for it. Placement matters: the environment secret stays off the runners when each runner starts on a different host from the orchestrator.

## Runner

A runner is a pod, VM, or container. It registers with Anthropic, takes a session, and checks out that session's repository. It has the secret it starts with, which is one of two things:

- the environment secret, or
- for an on-demand runner, the single-use secret that its `spawn-runner` hook receives.

By default, the tokens held by a runner and its sessions work only through an Agent Proxy for their environment. This default has exceptions, because some tokens also work without the proxy.

## Agent Proxy

The proxy holds the following:

- the Agent Proxy key, which identifies it to Anthropic
- any secrets you keep on its machine
- the key of its interception certificate authority (CA), which lets it decrypt sessions' requests
- the Anthropic tokens for runners and sessions, kept in memory

"Anthropic tokens" here means the runner and session tokens that the Anthropic API accepts directly. Sessions receive the interception CA's certificate and never its key. The proxy also sees the secret that a runner starts with.